An accountant installs a bookkeeping Model Context Protocol (MCP) server from a registry, and her agent fumbles the month-end close. Weeks later she learns that the vendor publishes a guide teaching agents the correct sequence, in a different repository with its own version numbers.

The MCP Skills Extension proposal (SEP-2640, created 2026-04-23) calls this problem fragmented distribution. With no convention for shipping a skill (a directory of agent workflow instructions) next to the tools it describes, the server and the skill are versioned, discovered and installed independently, and someone installing from a registry sees no hint that a companion skill exists. The remedy lies with the vendor: declare the extension, expose the skill's files as MCP resources on the bookkeeping server, and implement `skills/list` and `skills/get`, so that the guidance ships with the tools.